A contract-comparison tool sends two long agreements to Claude Opus 5.5 in every `speed: "fast"` request. Its prompts are large, so the developer wants to know how much input room remains before queuing the next pair, instead of finding out from a `429`.

Fast mode has its own rate limit, separate from standard rate limits, and the response reports its input side in three headers:

| Header | Meaning |
| --- | --- |
| `anthropic-fast-input-tokens-limit` | Maximum fast mode input tokens per minute |
| `anthropic-fast-input-tokens-remaining` | Fast mode input tokens still left |
| `anthropic-fast-input-tokens-reset` | When the fast mode input token limit resets |

The queue can hold a large pair when the remaining count is low and release it after the reset time. Room under this limit is not a guarantee, though: fast mode's ramp limits can still return a `429` after a sharp rise in usage.